Act, evidence and remedy are what an administrator needs in order to judge a flag on a Claude Managed Agents agent, and risk detection supplies each under its own heading once the finding is expanded. The account of the agent's behavior appears under **What Claude found**. The supporting evidence is under **From the transcript**. The recommended fix sits under **What to do**.